Grace's users sign in to her newsroom's archive server without trouble, yet each request ends in a `403` carrying an `insufficient_scope` error. She is certain she granted the permission in the login service.

On an OAuth-protected MCP server, that error means the token's `scope` claim doesn't contain the required scope, which is `mcp:tools` in the MCP authorization guide's example servers. A scope is a named permission carried by the access token.

Authorization servers don't all write scopes the same way. Some use a claim such as `scp`, and some use an array instead of a string. Grace should look at a test token and change the code that reads the claim to match. If the token uses a shorter name than clients request, she converts it to the full name in that same code.